Copying an older request body is how a developer at a houseplant-care app usually sets up a new timed agent job. The template has a name, an agent, an environment, a starting message and a schedule, and nothing about tools.

New scheduled deployments in Claude Managed Agents (beta header `managed-agents-2026-04-01`) should also set `async_tools` to `{"type": "enabled"}`. A deployment creates a session on each cron firing, and this setting gives every run's session async tools. With the Python SDK:

```python
deployment = client.beta.deployments.create(
    name="Morning watering review",
    agent=agent.id,
    environment_id=environment.id,
    async_tools={"type": "enabled"},
    initial_events=[
        {
            "type": "user.message",
            "content": [{"type": "text", "text": "Look over today's watering reminders."}],
        },
    ],
    schedule={
        "type": "cron",
        "expression": "0 7 * * *",
        "timezone": "America/New_York",
    },
)
```

Async tools change how a client answers calls, so any client code of hers that answers calls for these sessions has to account for the setting.